Reading an agent's tools, editing the list and sending it back carries a risk in the Claude Managed Agents beta: a custom tool's permission policy goes back to `always_allow` if the update leaves it out. The reset applies to session updates as well as agent updates. Before sending such a request, inspect each custom tool in it and confirm that the policy field is still present. That field is `permission_policy`; the Java and PHP SDKs call it `permissionPolicy`, and the C# and Go SDKs call it `PermissionPolicy`.